**Claude Tag AWS role connection: account requirements**

A Claude Tag AWS role connection, which lets Claude sign in to an IAM role with a short-lived identity token, works only with accounts in the standard AWS partition. Setting it up requires the ability to create two things in such an account: an IAM identity provider and an IAM role. Roles that live in AWS GovCloud (US) or in AWS China can't be connected.